**The plan-first prompt for Claude Tag**

A plan-first instruction asks Claude Tag in Slack to post what it intends to do before it makes any change. It fits well with handing over a discussion by pasting a thread link:

```text
@Claude read the thread linked below and take over the fix it describes. Post your plan here before changing anything.
```

Because the plan appears in the thread ahead of the work, the person who made the request can read it and redirect Claude before it starts.